**My team wants a little internal Claude Code tool that does one thing. A single-command plugin should be enough for that, shouldn't it?**

Yes, that is one of the cases the plugin-structure skill of Anthropic's plugin-dev plugin names. Its minimal plugin example, a hello-world plugin made of a `plugin.json` manifest and one markdown command file, lists four situations where the pattern fits: quick prototypes, single-purpose utilities, learning plugin development, and internal team tools with one specific function. Your tool falls under the last of these. The same small structure also suits someone who wants to try out an idea quickly or is writing a first plugin to learn how plugins work.